Efficient repository management when evaluating pull requests comes from cloning a repository only once and giving each PR evaluation its own lightweight git worktree on top of that base clone. The security audit takes place in the worktree that belongs to the PR, and removal of worktrees happens automatically. This is the architecture of the SAST (Static Application Security Testing) Evaluation Tool in the `claudecode/evals` directory of anthropics/claude-code-security-review, which lists Git 2.20+ as a requirement for worktree support.